The guarantee that sandbox code can bill only one customer depends on which credential actually reaches the Claude API. In Linked billing, part of the Claude Platform OAuth beta, that limit comes from the customer's own OAuth access token. If the client sends an API key as well or instead, the API uses the key to authenticate the call, and the single-customer limit no longer applies to it. The variable that lets this happen is `ANTHROPIC_API_KEY`, set in the same process as the token.